Luis maintains a booking assistant for a chain of bike rental shops. It has run for a long while on an API key that belongs to a workspace in the Claude Console. After hearing that new kinds of keys were available, he wondered whether his existing one had lost support.

It has not. Anthropic's changelog says that workspace API keys remain supported as a legacy option. They sit alongside two newer types that users can create in the Claude Console: personal keys, which act as the user, and service account keys, which act as a service account.

Luis can leave the booking assistant on its workspace API key. If he later wants admins to track the assistant's usage per account, he can create a service account key, which has its service account's permissions and stops working when that account is archived.